The 24-hour window for the Compliance API local session list (`GET /v1/compliance/apps/sessions/local`, Claude Enterprise sessions on users' machines) runs from the start of a walk through its pages. A cursor older than that is not rejected. It is accepted and re-evaluated against the current retention boundary, with the result that sessions whose oldest retained activity is about to age out of the retention period can be skipped.